**Stop reasons `end_turn` and `tool_use` in a Claude API agent run**

`end_turn` was the stop reason on the final answer from `claude-sonnet-4-6` in the regular tool-calling baseline of the Claude Cookbook guide on Programmatic Tool Calling (November 24, 2025). The stop reason is reported with each Claude API response. That last message held a single content block, which was text analyzing Q3 travel expenses. The response just before it carried the stop reason `tool_use` and contained tool use blocks in which the model requested more tool calls from the Python agent.